**I've been using `notifications/resources/updated` in MCP for a while. Can't I use it to tell my agent that a P1 incident was opened for one particular service?**

That notification can't carry the message you want. In the Model Context Protocol, `notifications/resources/updated` and the `list_changed` family report only that a URI or a list changed. They take no subscription arguments, define no payload schema and deliver no payload, so there is no way to ask for "P1 incidents for service X" or to receive the incident's data.

MCP Events, the official extension `io.modelcontextprotocol/events` (in Beta), fills that gap. Each of its event types has an `inputSchema` for subscription arguments and a `payloadSchema` for the delivered data, so "a P1 incident was created for service X" becomes something a client can subscribe to and receive.